Claude for Teachers, Anthropic's free offering for verified US K-12 educators, has two routes in. On the first, an individual educator verifies with a school email address and personally accepts the K-12 terms. On the second, an authorized administrator at a school or district sets up a free Claude Enterprise organization. Teachers then join through district single sign-on, and the school or district accepts the K-12 terms, including the data processing agreement (DPA), one time on behalf of everyone.